A freelance web developer, Jun, copied a file-editing declaration from an older project, which used `str_replace_editor`. His new client project runs on a Claude model whose name does not begin with `claude-3`, and he is unsure whether the old values apply.

They belong to the other group of models. The declaration is the schema stub for Claude's text editor tool, and the Claude Academy course "Building with the Claude API" gives every model whose name does not start with `claude-3` this one:

```python
{
    "type": "text_editor_20250728",
    "name": "str_replace_based_edit_tool",
}
```

Both fields change compared with his old project: the version string in `type` and the tool's `name`. Jun sends this stub with his Claude API requests. Version strings for all models are listed at https://platform.claude.com/docs/en/agents-and-tools/tool-use/text-editor-tool.